After the last edit, Anthropic's deck-refresh skill has Claude report what actually happened: how many values were updated across how many slides, what changed, and which flagged items were not changed. Its sample report opens with `Updated 11 values across 8 slides.` and includes a list headed `Still flagged — did NOT change:`. The skill also calls for visual verification checks on every edited slide, since a number that got longer might overflow its text box or push a table column width.